**What a null value means in Claude's effective organization settings**

A null in an organization's effective settings has to be read according to the type of the entry that holds it. For a whole-number setting, marked `type: "integer"`, null says that no limit or value is currently in force. For a single-string setting, marked `type: "string"`, null says that no value has been configured. On/off settings are Boolean objects whose `value` is true or false. All of these arrive as entries of the `settings` array from the Claude Compliance API call `GET /v1/compliance/organizations/{organization_id}/settings`.

```json
{"type": "string", "name": "claude_code_default_worker_environment_id", "value": null}
```